**Questions and answers: reviewing and tidying an Asana project by API**

The answers follow the Asana REST API reference in the asana-api skill, published in Anthropic's anthropics/claude-tag-plugins repository. Placeholders ending in `_gid` are Asana's string identifiers.

*Which call shows a project's tasks?*
`GET /projects/{project_gid}/tasks` does, with offset pagination. Its rows match those of `GET /tasks?project=`.

*Where are the status updates people posted on the project?*
They come from `GET /projects/{project_gid}/project_statuses`.

*How are the sections read and changed?*
`GET /projects/{project_gid}/sections` gives them in board/list order, and `POST /projects/{project_gid}/sections` adds one from `name` and an optional `insert_before` or `insert_after`. For one section, `/sections/{section_gid}` supports `GET`, `PUT` for renaming and `DELETE`. A task is moved in by `POST /sections/{section_gid}/addTask`, whose body has `task` and the same optional positioning fields.

*Which task field reveals the section?*
Request `memberships` through the `opt_fields` parameter, since it covers project plus section. Other key task fields are `name`, `notes`, `html_notes`, `completed`, `completed_at`, `assignee`, `assignee_status`, `due_on`, `due_at`, `start_on`, `projects`, `parent`, `num_subtasks`, `tags`, `custom_fields`, `dependencies`, `dependents`, `followers`, `permalink_url`, `created_at` and `modified_at`.

*Does marking a task done overwrite its other fields?*
It does not. `PUT /tasks/{task_gid}` replaces only what is sent, so this body completes the task and leaves the rest alone:

```json
{"data":{"completed":true}}
```

*What happens to a deleted task?*
`DELETE /tasks/{task_gid}` moves it to the trash.